**Trailing `text` block as a per-turn reminder**

A `text` block appended after the `tool_result` blocks of the same user message is the way to send a per-turn reminder in the Claude API without the beta `mid-conversation-system-clear-at-2026-08-21`. Earlier copies stay in place, because preserved-thinking models such as Claude Fable 5.2 check `thinking` blocks against the unchanged history. Claude Fable 5.2 acts on the newest copy. On Sonnet 5.5, avoid adding one after every tool result.

```text
user message content, in order:
  tool_result
  tool_result
  text   (the reminder)
```